On Tuesday morning, a team lead at a grocery chain gave Claude access to the loyalty app's repository in claude.ai. By lunch it was gone, and the only thing that had run was a job that read the list at dawn and sent it back at noon.

The job caused it. The list belongs to a Claude Tag Bundle, which gives Claude GitHub access wherever it is attached in Slack. In the Claude Tag API (beta, Claude Enterprise organizations only), an update doesn't merge. It replaces each list that the request sends and removes every repository left out, even one added in claude.ai after the read.

A list that isn't sent stays as it was. Sending only `repositories` leaves `read_only_repositories` untouched, and the reverse also holds. The job should read just before it writes and send only the list that it means to change.